**A teammate says that once the Claude API returns a response, the turn is over and we should move to the next user message. True?**

Not always. Check the response's `stop_reason` field first, because three values tell you there is more to do:

- With `max_tokens`, the response hit the `max_tokens` limit. Increase `max_tokens` or use streaming.
- With `tool_use`, Claude wants to call a tool. Execute the tool and continue the conversation.
- With `pause_turn`, the model paused and can be resumed. You will see this in agentic flows, and the follow-up is to resume the turn.

Your teammate's rule does fit a response that ends in `end_turn`, which means Claude finished naturally. Applied to the three values above, it would leave you with a truncated answer, an unexecuted tool call or an abandoned paused turn.